Someone who wants financial data and analytics from S&P Global or LSEG available directly inside Claude can find plugins for that in the GitHub repository holding Anthropic's financial services plugins. Besides the core plugin and its add-ons, the repository carries plugins built by partners, and these are the partner-built LSEG and S&P Global plugins.